**Imports for a first Claude request in Rust**

Sending a basic message to the Claude API from Rust takes a client, a set of request parameters, a message and a model. The Anthropic SDK for Rust, a public beta crate named `anthropic`, splits these across two paths. The request types `MessageCreateParams`, `MessageParam` and `Model` are found under `types::messages`, and the client type, `Client`, is imported straight from the crate root.

```rust
use anthropic::{Client, types::messages::{MessageCreateParams, MessageParam, Model}};
```